Where do workloads with protected health information (PHI) go for a Claude Platform customer that has both a Business Associate Agreement (BAA) and Legacy Zero Data Retention (ZDR)? A separate organization with HIPAA readiness turned on is the answer when BAA coverage doesn't depend on Legacy ZDR. When it does, the Legacy ZDR workspace is used, inside an organization for which Anthropic holds no record confirming that it is PHI-free. Either way a new organization, discussed with the Anthropic account team ahead of accepting the terms, is what hosts Enterprise Frontier Safeguards (EFS, in beta).